The **Skills and plugins** tab, under **Claude's access** in **Organization settings > Claude Tag**, is where an admin adds a plugin or skill for all of Slack. A plugin is a packaged set of skills, which are reusable instructions. On the tab, click **Add**, pick the plugin or skill, and click **Add** again. To limit where it applies afterward, open its page from the same tab and use **Assign access**.